An astronomy group's data-analysis helper must leave Claude Mythos Preview in the middle of several long sessions. The team assumes the newest model is the safest destination for keeping the reasoning built up so far.

That assumption fails here. Thinking blocks carry Claude's reasoning between turns, and a switch from Claude Mythos Preview keeps them usable only when the destination is Claude Fable 5 or Claude Mythos 5. On any other model, the API drops those blocks for the request, without billing or an error, and the model answers without them.

Fable 5 and Mythos 5 have a short reading list of their own: each other, Mythos Preview, Claude Opus 5, and the earlier group of Opus 4.8, Sonnet 5, Haiku 4.5, and earlier Opus, Sonnet, and Haiku models. To retain the sessions' reasoning, point them at one of those two and resend the whole conversation.